Rotation of an MCP tunnel's token invalidates the current token and issues a new one, yet it does not sever cloudflared connections that are already established. That gives you a three-part procedure on Claude Platform, where MCP tunnels are in research preview: rotate in the Claude Console, redeploy the tunnel stack (the software running inside your network) with the new value, and let the old connections drain. Rotating requires the admin role in your organization.